# Code review: a result from an MCP 2026-07-28 server

The server under review implements the Model Context Protocol (MCP) specification version 2026-07-28. For a request that succeeds with no data to return, it sends this:

```json
{
  "jsonrpc": "2.0",
  "id": 7,
  "result": {
    "_meta": {
      "io.modelcontextprotocol/serverInfo": { "name": "ExampleServer" },
      "dev.mcp/buildTag": "nightly"
    }
  }
}
```

**Blocking: `resultType` is missing.** Clients read this field to determine how to parse the result, and a server on this protocol version MUST include it. The rule that clients treat an absent value as `"complete"` exists for backward compatibility with servers on earlier versions. It does not release a 2026-07-28 server from the requirement.

**Blocking: `serverInfo` lacks `version`.** The key holds an `Implementation` object, in which `name` and `version` are required and the remaining fields are optional. Sending the key is right, because servers SHOULD include it on every response unless specifically configured not to. Expect clients to use it for display, logging and debugging only. The value is self-reported and unverified by the protocol, so clients SHOULD NOT change behavior or make security decisions based on it.

**Blocking: the custom key uses a reserved prefix.** A result's `_meta` is a `ResultMetaObject`, which extends `MetaObject` with the optional `serverInfo` key and permits further keys. All `MetaObject` naming rules carry over, and `dev.mcp/` is reserved because its second label is `mcp`.

The corrected response:

```json
{
  "jsonrpc": "2.0",
  "id": 7,
  "result": {
    "resultType": "complete",
    "_meta": {
      "io.modelcontextprotocol/serverInfo": { "name": "ExampleServer", "version": "1.0.0" },
      "com.example/buildTag": "nightly"
    }
  }
}
```